Permanently closing a Claude account from the Android app ends with a tap on "I Understand." The route there starts at the menu button in the upper left corner, continues to your initials in the lower left corner, then "Profile," and then "Delete Account," found under Account Actions. These are the steps for Claude for Android. No recovery is possible afterward. Cancel a Pro or Max subscription and wait for it to lapse first; some accounts, as noted in account settings, need Anthropic's support team.